One agent in a real-estate analysis product reads listings, checks zoning documents and drafts reports, all in sequence from a single swollen prompt. The developer suspects the work should be split but is unsure along which lines.

Multiagent coordination in Claude Managed Agents (beta) fits complex tasks that cross a variety of surfaces, or that consist of several well-scoped tasks serving one goal. Three patterns work well.

Parallelization sends independent subtasks out simultaneously, such as separate listing files, and the agent synthesizes the results. Specialization routes work to agents with domain-focused system prompts and tools, such as a zoning agent, so no single agent carries every capability. Escalation consults a more capable agent or model for a subset of complex subtasks. To consult a model, give the session an advisor, a model that the main agent asks for guidance mid-turn. Advisor models are not available on Amazon Bedrock.